Dele is building a trip planner on Claude through Amazon Bedrock. His weather lookup takes one argument called `x`, and when that argument arrives empty, the function calls the weather service anyway.

Two practices for Python tool functions, the plain functions executed when Claude needs additional information, address this. The first is to use well-named, descriptive arguments, so `x` becomes `location`. The second is to validate inputs and raise an error if they fail validation.

The `get_weather` example in the Claude with Amazon Bedrock course does both. It raises a `ValueError` if `location` is empty, and otherwise it returns a weather API response as JSON. Dele can add the same kind of check at the top of his function:

```python
if not location:
    raise ValueError("location cannot be empty")
```

A clear message matters, because Claude will try the call a second time after an error.